**Why a subfolder stays blocked after a Claude Code exception**

If `secrets/public` is still unreadable after `Read(!secrets/public/**)` has been added below the deny rule `Read(secrets/**)`, Claude Code is behaving as designed. Once a rule blocks a directory as a whole, no carve-out can open a file within it again, so the `public` subfolder shares the fate of the rest of `secrets`. This is a limit of the `!` negation, the gitignore-style exception that Claude Code accepts in deny and ask permission patterns.